# Why output length dominates an agent's bill

Text that Claude writes is more expensive than text it reads. On Claude Haiku 5.5, Claude Sonnet 5.5, Claude Opus 5.5, Claude Fable 5.2, and Claude Fable 5.1, an output token is priced at five times an input token. A request for a shorter answer therefore lowers cost directly.

An agent loop, in which the model takes repeated turns over a growing conversation, compounds the effect. Whatever the model writes on turn two returns as input on turn three, on turn four, and on each turn after that. A long answer is charged once when generated and again every time it is sent back.

Anthropic measured how much the requested format matters with a small agent that triages bug reports, run on an earlier model. The model and tools stayed fixed, and three final-answer instructions got three runs each. A one-line answer came to $0.49 USD per run, the original two-line answer to $0.57 USD, and a memo with six headed sections to $1.40 USD. Accuracy against the correct labels fell between 78% and 85% for all three, inside run-to-run noise. The memo looked more thorough and cost much more, without a measurable gain in correctness. A prompt should request the answer someone will actually read.

Brevity belongs in the prompt, and shrinking `max_tokens`, the Claude API's cap on a single response, is no substitute. Thinking is counted toward that cap, and many Claude models think by default, so a response under a small cap can finish with no text at all. Even a one-word reply needs space for thinking. Billing follows generated tokens, so leaving the cap generous costs nothing in itself, and lower effort usually generates fewer tokens.